**Q: We're an Azure shop. I searched the Claude Desktop on 3P keys for "inferenceAzure" and got nothing. What should I look for?**

Search for `inferenceFoundry`. The Azure AI Foundry connection keys in Claude Desktop on 3P (third-party) use that prefix. Two of them are `inferenceFoundryResource`, which the app names Azure AI Foundry resource name, and `inferenceFoundryBaseUrl`, named Azure AI Foundry base URL.

Both are in the Connection category, and both carry the Admin Console badge, so they also work with an Admin Console deployment. Like other managed-configuration keys, they can be set in an MDM profile or the local configuration file, or returned from a bootstrap server, unless a label in the entry says otherwise.